When an existing Claude Managed Agents agent rejects updates and its new sessions are refused with a 400, check the names of the custom tools it stores. One disallowed name explains both symptoms: no new session may run with the offending tool, and the agent takes an update only if that update supplies a `tools` array that no longer contains it. The tool to remove is any custom tool whose name starts with `ant__`.